A community theater's spring festival is over, and the developer of its box-office app deletes `agents/festival-guide.md` and the `skills/seating-chart/` folder. She then starts a checklist of things to clean up by hand, because both resources still exist on the Claude API.

The checklist isn't needed. `ant apply`, the `ant` CLI command (version 1.30.0 or later) that creates and updates Claude API resources from files, treats a deleted file cautiously: it prints a warning and leaves the resource in place. Removal happens only with the `--prune` flag:

```bash
ant apply --prune
```

Pruning acts differently by kind. The festival agent is archived, like any resource other than a skill. The seating-chart skill is deleted. At an interactive terminal the command shows its plan and waits for approval, and adding `--dry-run` prints the detailed plan without changing anything.